A developer at a publishing house must have Claude alter Word files that already exist, and some changes are too intricate for ready-made methods. The docx skill, an example in Anthropic's guide "How to create Skills," tells Claude to use the Document library for editing existing documents. It is a Python library for OOXML manipulation that handles infrastructure setup automatically and provides methods for manipulating the document. For complex scenarios, it also gives direct access to the underlying DOM. In the skill's workflow, Claude reads all of `ooxml.md` (~600 lines), unpacks the file, runs a Python script that uses the library, and repacks:

```bash
python ooxml/scripts/unpack.py <office_file> <output_directory>
python ooxml/scripts/pack.py <input_directory> <office_file>
```

New documents use docx-js instead.